**What the employment-legal `customize` skill reads first**

The `customize` skill in Anthropic's employment-legal plugin (repository anthropics/claude-for-legal) begins by telling Claude to read two files, the plugin config and the shared company profile one level up:

```
~/.claude/plugins/config/claude-for-legal/employment-legal/CLAUDE.md
~/.claude/plugins/config/claude-for-legal/company-profile.md
```

When the plugin config does not exist, or still holds `[PLACEHOLDER]` values, Claude is to direct the user to `/employment-legal:cold-start-interview` first. The reason given is that customize adjusts a profile the user already has.